Tomasz, a graduate student, is three weeks from submitting his thesis and uses Claude Max every day for feedback on his drafts. He plans to move to a Claude account under another email address, but he has been putting off cancelling because he fears losing what he paid for the moment he clicks the button.

He can cancel now without that loss. When a Claude Pro or Max plan is cancelled, the cancellation takes effect at the end of the current billing period, and the paid plan stays usable until that period ends. Tomasz goes to Settings > Billing, finds the Cancellation section and clicks "Cancel," then keeps working on Max through the remainder of the period. He should cancel at least 24 hours before his next billing date so that the following period isn't charged.